**Q: What basic details does /client-comms-log ask for when I log a contact with `--add`?**

In the legal-clinic plugin from Anthropic's anthropics/claude-for-legal repository, `--add` mode captures the case ID, which is required, and the date and time, which default to now. Direction is `in` for client to clinic or `out` for clinic to client. Medium takes one of these values:

```
call | email | text | letter | in-person | video | voicemail-left | voicemail-received
```

The entry also names the student and the person on the client side. That is normally the client's name, but it is written as "third-party: [description]" when the contact comes from opposing counsel, a family member or someone similar. Duration or length is recorded as well, with examples such as "10 min call", "3-paragraph email" and "45 min in-person meeting".